To give Claude ticket triage, escalation management, response drafting, customer research and knowledge base authoring for a support team, run a pair of commands in order. Begin by adding the marketplace:

```
claude plugin marketplace add anthropics/knowledge-work-plugins
```

Next, install the plugin from it:

```
claude plugin install customer-support@knowledge-work-plugins
```

The identifier `customer-support@knowledge-work-plugins` joins the plugin's name to the marketplace's name, and what it installs is Anthropic's Customer Support plugin.